**I ran `apt install sox` in WSL, but Claude Code still reports `Voice mode could not find a working audio recorder in WSL`. What am I missing?**

You're missing SoX's PulseAudio backend. Voice dictation in WSL depends on WSLg, and WSLg routes audio through PulseAudio, not through an ALSA device. Installing `sox` by itself brings in the ALSA backend, which can't record on WSL since `/dev/snd` doesn't exist there. Install the PulseAudio backend explicitly:

```bash
sudo apt install sox libsox-fmt-pulse
```

If WSLg isn't available to you, as on WSL1, run Claude Code in native Windows instead.